`session.status_terminated` always ends a loop that reads a self-hosted Claude Managed Agents event stream. `session.status_idle` ends it too, except when `stop_reason.type` is `requires_action`, which marks a pause for a tool call. `session.error` is reported and the reading continues, since the server can retry a failed model call and complete the turn. In Python:

```python
for event in stream:
    match event.type:
        case "session.error":
            print(event.error.message if event.error else "unknown")
        case "session.status_idle":
            if event.stop_reason.type != "requires_action":
                break
        case "session.status_terminated":
            break
```